Subscription changes, order support, and edge cases that formerly went to a human make up the high-volume conversations that certain customer support AI agents now take on. The businesses using them include companies like Mixpanel and on-demand services in retail and travel. These agents are deployed by Delight.ai, and the description comes from Clara Park, a software engineer on Sendbird's AI/ML team, speaking in an interview with Anthropic.